An operator whose terminal already exports `ANTHROPIC_API_KEY` can write a model gateway's key into `.env` and still start a self-hosted Claude Managed Agents server with the exported one. On Docker Compose the shell takes precedence over `.env`, and the same holds for `ANTHROPIC_BASE_URL` and `ANTHROPIC_AUTH_TOKEN`. Keep the gateway's address and credential in `.env` rather than the shell, and begin each `docker compose` command with this prefix:

```bash
env -u ANTHROPIC_BASE_URL -u ANTHROPIC_API_KEY -u ANTHROPIC_AUTH_TOKEN
```